**Q: I use the GitHub and Stripe MCP servers daily. Do they have anything to do with the "state handles" in SEP-2567?**

SEP-2567, the Model Context Protocol proposal created 2026-03-11, lists both official remote servers as existing examples of the pattern, in which a create tool returns an ID and operate tools take that ID as an argument.

| Server | Create tool and returned ID | Tools taking that ID |
| - | - | - |
| GitHub | `create_pull_request`, PR number | `pull_request_read`, `update_pull_request`, `merge_pull_request` |
| Stripe | `create_customer`, customer id | `create_invoice`, `list_subscriptions` |

The PR number and the customer id play the role that the proposal gives an explicit state handle: a name for server-held state that the model carries from one tool call to the next.